Makebox is the connector included in Create Listing for Etsy, a Claude marketplace plugin that drafts Etsy listings from a photo and a few facts. The connector connects to mcp.makebox.ai, and it appears in the plugin's list of what is included, together with the plugin's skills.